A contractor has just joined a mobile game studio. The studio's review instructions are already written down in the repository, and she wants her work checked against them locally. She is unsure what to type and whether her subscription covers it.

In Claude Code, she runs one command:

```
/code-review
```

This starts a local code review. As Anthropic's changelog announced on Nov 30, 2026, such reviews follow the instructions in the root REVIEW.md file on the repository's default branch, which is where a team records its severity guidance, skipped paths, and extra checks.

Her subscription tier is not an obstacle as long as it comes with Claude Code, because the command works on any plan that includes Claude Code. The version does matter: she needs Claude Code 2.1.333 or later, so an older installation has to be updated first.